`localhost` and `127.0.0.1` are the exceptions: at those addresses, the web console of a self-hosted Claude Managed Agents server lets you sign in over plain HTTP. Any other address, such as `cma.example.com`, needs HTTPS for sign-in to work. You get HTTPS by putting a proxy that terminates TLS in front of the server's port 8400.